**Organization setup events in Claude Enterprise audit logs**

Audit logs, which only Claude Enterprise organizations have, record one row per event. The `event` column names what happened, `event_info` carries details specific to that kind of event, and `entity_info` describes the object affected when there is one. Several events describe changes to the organization's domain and identity settings.

Domain capture leaves two traces. When it is initiated for the organization, the log records `org_domain_add_initiated`, which lists no event info fields. Once domain capture is verified, the log records `org_domain_verified`, whose event info holds `domain`, the domain that was verified. Of the pair, only the verification event names the domain.

Turning JIT (just-in-time) provisioning on or off produces `org_jit_toggled`. The event name is the same in both directions, so the reader checks `jit_provisioning_enabled` in the event info to learn whether the feature is enabled. The JIT event and both domain events have no entity type, and all three were added on 2024-09-04.

Connecting a Microsoft Entra tenant to the organization produces `org_entra_tenant_linked`, which carries three details:

- `entra_tenant_id` is the ID of the Microsoft Entra tenant.
- `signer_oid_hash` is a hash that identifies the Microsoft account that signed in.
- `role_template_id` is the ID of that account's Microsoft Entra role.

An Owner or Primary Owner sees these rows by exporting the logs, and each export covers the past 180 days.